**Q: Raw video in the Zoom Video SDK for Linux comes off a pipe on each user object, so raw audio must come from a pipe on the user too. Have I got that right?**

That is mistaken. User pipes carry raw video and raw share data, while raw audio is received through the audio helper. The Zoom plugin's singleton-hierarchy guide says to call `getAudioHelper()->subscribe()` and then implement the callback for the kind of audio you want. `onMixedAudioRawDataReceived()` delivers mixed audio, and `onOneWayAudioRawDataReceived()` delivers per-user audio. So even audio for an individual participant starts from the helper's `subscribe()` call.

```cpp
IZoomVideoSDKAudioHelper* audio = sdk->getAudioHelper();
audio->subscribe();  // For raw audio callbacks
```